**Getting the whole result set or a capped number of messages**

A request to `GET /v1/compliance/apps/chats/{claude_chat_id}/messages` that names no maximum receives every result in a single response. A Claude Compliance API client that wants fewer messages at a time can cap the count at any value from 1 through 1000. The query parameter that sets this cap on the Get chat messages endpoint is `limit`.